**The `--output-format` flag of `claude -p`**

`--output-format` controls how Claude Code returns a response in non-interactive mode (`claude -p`). It has three values:

* `text`, the default, gives plain text.
* `json` gives structured JSON holding the result, the session ID, and metadata; the text answer is in the `result` field.
* `stream-json` gives newline-delimited JSON for real-time streaming.

This command returns a project summary as JSON:

```bash
claude -p "Summarize this project" --output-format json
```